Customers of a furniture shop often paste long product links into their messages to the shop's support agent. Dan, who maintains the agent, would rather it not open any address just because someone typed it, and he asks whether he can switch that off.

He can. The agent is a Claude Managed Agents agent managed through the `anthropic_beta_agent` resource of the Anthropic Terraform provider. The block `tools.agent_toolset_20260401.configs.web_fetch.url_sources.user_input` controls whether URLs in the text of user messages may be fetched. It has two options: `all`, the default, and `none`.

```terraform
# under tools.agent_toolset_20260401.configs.web_fetch.url_sources
user_input = { none = {} }
```

Unlike the neighboring `server_tool_results` and `client_tool_results` blocks, which accept an `only` or `except` list of tool names, `user_input` has no such list. The choice covers URLs in user messages as a whole.